A company builds a clinic intake assistant on Claude through Amazon Bedrock, and its traffic includes protected health information (PHI). The developer holds a list of signed contracts and wants to know which of them clears the way for Anthropic's enterprise safeguards.

Two rules apply to Enterprise Frontier Safeguards (EFS) on Bedrock, a beta, and each involves a Business Associate Agreement (BAA) with a different party. A BAA with the cloud provider doesn't lift the restriction on PHI: EFS must not be used for traffic that includes it. A BAA with Anthropic has a broader effect: EFS on Bedrock is not currently available to that organization.

So the intake traffic stays off EFS, and the developer should check whether an Anthropic BAA is on the list before planning EFS for any other Bedrock workload.